Debugging a PHP trivia-quiz generator, its maintainer needs the HTTP response behind a Claude call as well as the parsed message, and types `withRawResponse()` out of habit. No such method exists in the Claude API PHP SDK.

The SDK exposes the HTTP response through `->raw`. Its methods differ from the regular ones in one way: they take a single array of the usual camelCase keys, such as `maxTokens`, not named arguments. Calling `parse()` on the response produces the normal result:

```php
$response = $client->messages->raw->create([
    'model' => 'claude-opus-5-6',
    'maxTokens' => 1024,
    'messages' => [['role' => 'user', 'content' => 'Hello']],
]);

$message = $response->parse();
```

One request therefore serves both purposes. `$response` gives access to headers through `getHeaderLine()`, and `$message` is what the quiz code was already working with.